A grant coordinator at a nonprofit has finished the budget for a funding application and needs the program director to approve this exact version, not the draft from Tuesday. She is in the middle of writing the narrative with her AI assistant and would prefer not to break off. With Rockhopper MCP, listed in the Claude marketplace, users can request, approve or cancel a review on a specific version of a file without leaving their workflow. Four of its tools deal with reviews: `create_review_request`, `approve_review`, `cancel_review` and `get_reviews`. Because a review is tied to a specific version, the coordinator's request refers to the budget she just finished, provided that file is enrolled in the Rockhopper workspace.